**Q: One of my plugin's settings is a file path. Which check should run before the script uses it?**

Check for path traversal. For Claude Code plugins whose settings contain file paths, the plugin-settings skill in the plugin-dev plugin (anthropics/claude-plugins-official) gives an example that rejects any path containing `..`. It reads a `data_file` field from the settings file's YAML frontmatter, stored in `$FRONTMATTER`, and tests it with a bash pattern match:

```bash
FILE_PATH=$(echo "$FRONTMATTER" | grep '^data_file:' | sed 's/data_file: *//')

# Check for path traversal
if [[ "$FILE_PATH" == *".."* ]]; then
  echo "⚠️  Invalid path in settings (path traversal)" >&2
  exit 2
fi
```

On a match, the script prints an invalid-path warning to stderr and stops with `exit 2`.